Drafting an on-call runbook for a parcel-locker company, an engineer writes "end the stuck dispatch job" as one step with one secret. With Claude Managed Agents (beta) on self-hosted workers, it takes a lookup first, and the lookup has its own credential rule.

The stop call needs the ID of the work item for that session. Stops run from operations tooling rather than the worker host, so nothing fills in `ANTHROPIC_WORK_ID` there. The runbook should read:

1. Call the List Work Items endpoint to find the ID. It rejects the organization API key, so send the environment key:

```
Authorization: Bearer $ANTHROPIC_ENVIRONMENT_KEY
```

2. Set `ANTHROPIC_WORK_ID` to the target item's ID.
3. Call `POST /v1/environments/{environment_id}/work/{work_id}/stop` from outside the worker host with the organization API key.

The on-call engineer thus needs the environment key for step 1, even if the organization API key is already at hand.